**I'm starting a literature review and I'm honestly not great at database searching. What sort of thing could I ask Claude for once the OpenAlex connector is added?**

You can make the requests you would bring to a librarian. OpenAlex's listing in the Claude marketplace uses that comparison, saying the connector lets Claude "search the literature the way a librarian would." It offers three sample requests: the most-cited papers on a topic since a given year, recent open-access reviews, and everything a lab has published. For a literature review, that could mean naming your topic and a starting year and asking Claude for the papers cited most since then. The searches run against OpenAlex, a free, open index that the listing says holds more than 250 million scholarly works.